**What an LLM gateway does for Claude Code**

An LLM gateway is a service placed between Claude Code and the cloud provider, where it takes care of authentication and routing. It suits an organization with any of three needs: usage tracking centralized across teams, custom rate limiting or budgets, or authentication managed from one place. An LLM gateway is not the same thing as a corporate proxy, which routes traffic through an HTTP/HTTPS proxy, though the two can run together.